Planning and reviewing BigQuery reporting without queries being run automatically is the approach of one plugin in the Claude marketplace. It draws on authorized metadata, redacted exports or schemas, and automatic query execution is ruled out by its listing. A user who supplies a schema and asks for a review of GoogleSQL reporting, for example, should not expect the plugin to run that SQL on its own. The plugin is named Google BigQuery - Automations.app.